**Q: We're a tiny team leaning heavily on AI. Surely payroll, legal and the rest of the back office only matter once headcount is large?**

Anthropic's Founder's Playbook disagrees. It says a Scale-stage company generally needs organizational infrastructure like hiring, payroll, accounting and legal operations regardless of how many people are running it. At the earlier Launch stage, systematizing operations meant automating the workflows that consumed the founder's attention. A startup at Scale has to grow a broader set of operational functions, which the guide calls in some ways more consequential. Its examples are financial reporting, compliance monitoring, contract management and customer support.